Anthropic's Financial Analysis Solution (FAS) is a foundation on which financial institutions can build AI agents, and it includes native connections to Databricks, Snowflake and Box. Anthropic groups these three under enterprise analytics. They give agents access to an institution's proprietary data lakes, its financial models and its internal research.